**Reaching the MCP configuration in Claude Desktop**

Adding a local MCP (Model Context Protocol) server to Claude Desktop starts with opening its configuration file. The settings within the Claude window are the wrong place for this. The path is:

1. Click the Claude menu in the system menu bar.
2. Select "Settings...".
3. Open the "Developer" tab in the left sidebar.
4. Click "Edit Config".

That last click brings up the existing configuration, or makes a new file when there isn't one.